# Memo to a new teammate: why the assistant sometimes goes quiet

Our report assistant runs `claude-opus-5-6` on the Claude Messages API with async tools. We answer `build_report` right away with a `"running"` result. When Claude has nothing else to do or say, it calls the wait tool, and we hold that call by leaving it unanswered.

Normally the report finishes and a single message does two jobs. It answers `wait` (`toolu_02`), and it delivers the late result by reusing the `tool_use_id` of the original call (`toolu_01`). A final result needs no `status`:

```json
[
  { "type": "tool_result", "tool_use_id": "toolu_02", "content": "A result arrived." },
  { "type": "tool_result", "tool_use_id": "toolu_01", "content": "Job 7: report built, 14 pages." }
]
```

Those two blocks may swap places. Any text goes after both.

When the user writes during a held wait, we release it and put their text last. If a call stays running, we follow Anthropic's recommendation and extend the wait answer's `content` with a space and this:

```text
If a message from the user follows that you have not answered and it needs a tool call, make that call now. Otherwise write your reply in a response with no call, even if you can only say that the work is still running. Do not call wait in that response.
```

Two gaps explain the silences. What Claude writes ahead of a `wait` call doesn't always come through as a `text` block. Also, a user message delivered while Claude is calling other tools has no wait answer to carry that wording, and Claude's reply often never reaches us. If the message isn't urgent, we keep it until Claude calls `wait` alone or ends its turn.